**How Claude Code 2.1.284 and 2.1.285 changed which model runs**

Several different mechanisms can decide which model answers a request in Claude Code: a provider default, a pinned model, a family choice or a fallback. Two releases in late September 2026 touched all four.

*Defaults.* Version 2.1.284 (September 28, 2026) added Claude Sonnet 5.5, whose model ID is `claude-sonnet-5-5`, and made it the default Sonnet model on the Anthropic API. It arrived with a 1M context window, priced at $2/$10 per Mtok (million tokens), with cache reads for that model at $0.20/Mtok.

*Pins.* A session can pin an Opus model through `ANTHROPIC_DEFAULT_OPUS_MODEL` or `modelOverrides`. The same release changed safety-related model switches in such sessions. On the Anthropic API, the API began picking the model to switch to for each kind of flag, and the pinned model no longer determined that choice.

*Family choices.* Claude Tag gained options such as "Opus (latest)" in 2.1.284. A family choice could be set for a thread, for a channel default or for a person's own DM, and it followed the newest model in that family.

*Fallbacks.* Version 2.1.285 (September 29, 2026) addressed Bedrock and Vertex AI sessions in which an admin had removed access to the default model. Instead of failing, these sessions switched to an older available model of the same tier, and session titles and summaries fell back with it. The start-up model checks on Bedrock and Vertex also began remembering models that the account could not use for up to a day, where earlier versions had re-checked them on every launch.